`async_tools={"type": "enabled"}` appears next to `agent` and `environment_id` in the standard Python pattern for opening a Claude Managed Agents session. The agent is referenced by type, ID and version, and it must have been created earlier; the environment is referenced by ID. The object that `client.beta.sessions.create` returns exposes `id` and `status` for reading.

```python
session = client.beta.sessions.create(
    agent={"type": "agent", "id": agent.id, "version": agent.version},
    environment_id=environment.id,
    async_tools={"type": "enabled"},
)
print(session.id, session.status)
```